Enterprise configuration is a capability of Claude Desktop, Anthropic's desktop app for Claude, and it lets the app be configured for enterprise use. The Claude Help Center treats it as a topic of its own, in an article titled "Enterprise configuration." That article is in the General group of the Claude Desktop collection, together with the installation article and the deployment guides for Windows and macOS.